**Which columns the sign-up sheet needs**

A university lab manager, Tobias, is building a form that collects requests to join the lab's Anthropic organization. He wants to know the smallest set of details to gather before his backend adds anyone.

His backend will call the Claude API's Create Invite endpoint, `POST /v1/organizations/invites`. Its request body has two required fields and one optional field:

- `email` is required and must be a string in email format.
- `role` is required and is one of `billing`, `claude_code_user`, `developer`, `managed` or `user`.
- `rbac_group_ids` is an optional array of group IDs, accepted non-empty only for Claude Enterprise organizations with RBAC groups.

```json
{
  "email": "user@example.com",
  "role": "user"
}
```

No organization type accepts all five roles. Console and API organizations accept `user`, `developer`, `billing` and `claude_code_user`, while Claude Enterprise organizations accept `user` and `managed`, so Tobias limits his dropdown accordingly.